**What waiting on a customer changes, and what it leaves alone**

Waiting too long for a customer's reply leaves the bid decision untouched in Anthropic's claude-for-manufacturing plugin. Nobody has ruled yet, so `bid_decision_state` reads `draft`, and the inquiry counts as `open` when it comes to making a decision. The plugin's intake form contract, emitted by `customer-inquiry-intake` and consumed by `quote-build`, calls an inquiry in this condition stale and records that in the separate `inquiry_state` field.